**Q: I've just made a Zoom user through the API and want to book a meeting for them, but apparently they have to be "active" first. How do I know when that happens, or can I skip the wait?**

The "User and Meeting Creation Chain" guide in the Zoom plugin for Claude (anthropics/knowledge-work-plugins) places an activation step between creating the user and creating the meeting, and it gives three ways to handle it:

- **Polling:** call `GET /users/{userId}` repeatedly until the `status` field equals `"active"`.
- **Webhook:** listen for the `user.activated` webhook event.
- **Auto-activation:** create the user with the `autoCreate` action, which activates the user automatically.

The third option removes the wait, but it is chosen when the user is created with `POST /users`. The guide's headings label polling as simple and the webhook as recommended for production.